Inputs and results travel through separate places when a Claude Managed Agents (beta) agent works on files. Take an agent that reads a sales CSV and produces a Markdown summary. The CSV, mounted by the developer, is a copy that the agent can read but not alter, and it sits under `/mnt/session/uploads/`. The summary needs to reach the developer through the Files API as a session-scoped file, so the agent writes it to `/mnt/session/outputs/`.